A `budget` change sent through Update Session, the beta Claude Managed Agents endpoint on Amazon Bedrock (`POST /anthropic/v1/sessions/{session_id}`), does more than alter the session's enforced spend ceiling. It also restarts the work that the budget had stopped. The client does not need to send a new event for the work to continue. The budget can be changed until the session is terminated.